Deploying the desktop app against a cloud provider does not, by itself, bring anyone's Claude Enterprise history along. History arrives when every user sits at their own computer and runs a one-time import that copies their own work across. Admins therefore plan for two pieces of work, an organization-level deployment and an import by each user. Together these make up the move to Claude Desktop on a third-party provider, known as Claude Desktop on 3P.